**Design note: keeping heavy tool output out of a long Claude API agent loop**

Our agent runs many turns, and several of its tools return large results. The design has to hold for Claude models that run the preserved-thinking check (listed on Anthropic's Preserved thinking page), which compares the conversation as sent and treats client rewrites of earlier turns as edits.

*Size results on entry.* On those models, collapsing an old tool result in the client invalidates all the thinking blocks after it, and there is no workaround. Tool results and images are therefore cut to size before they are first sent. Later clearing goes through server-side context editing or compaction.

*Isolate bulky steps.* A self-contained step runs in a subagent: a nested loop, possibly on a cheaper model, that absorbs its large results and reports one line. We accept that it starts its own prefix and reuses none of the parent's prompt cache. Steps whose intermediate output the main model needs for a good decision stay in the main loop.

*Fix the tool list at the start.* Rarely used tools are declared up front with `defer_loading`, so tool search loads their definitions on demand. This remains valid in a running conversation, which editing `tools` midway would not.

*Fallback for client-side reduction.* Should the client ever need to shorten history itself, it either replaces everything with one summary message that replays nothing earlier, or prunes and removes all subsequent thinking blocks, giving up that reasoning.

*Validation.* Deferring context can add discovery turns in which the model fetches what it once read inline. On Anthropic's cookbook workload, a manual placed behind a tool cost about the same as explicit cache breakpoints and lost accuracy. Each deferral is tested against our eval.